**Gateway wants the key in `x-api-key`, but the server is sending a bearer token. How do I change the header?**

Add `send_as` to `inference.credentials`. It names the header that carries the key. When it's missing, a self-hosted Claude Managed Agents server sends `Authorization: Bearer <key>`, which is the behavior you're seeing.

For the `gateway` provider with one long-lived key, the block looks like this:

```yaml
inference:
  credentials:
    supplier: env
    env: { var: LLM_GATEWAY_KEY }
    send_as: { header: x-api-key }
```

With `supplier: env`, the key lives in an environment variable, and `env` tells the server which one. Write only the variable's name in the settings file, here `LLM_GATEWAY_KEY`, and never the key itself.